**The 1 to 1000 range when listing spend limit increase requests**

A default of 20, a floor of 1 and a ceiling of 1000 bound one numeric setting on the Claude API's List Spend Limit Increase Requests endpoint. A caller who is content with 20 can send nothing, since the setting is optional, and a caller who wants the highest allowed value sends 1000. On `GET /v1/organizations/spend_limit_increase_requests`, that number goes in the query parameter `limit`.

```
GET /v1/organizations/spend_limit_increase_requests?limit=1000
```